Adding `"ref": "main"` to a plugin marketplace source turns it into a different source as far as Claude Code's allowlist is concerned. If the administrator listed `{ "source": "github", "repo": "acme-corp/plugins" }`, a source for that repository carrying `"ref": "main"` doesn't match the entry, and neither does one carrying `"path": ".claude-plugin/marketplace.json"`. The cause is the exact matching rule of the managed `strictKnownMarketplaces` key, under which `ref` and `path` must agree or be left undefined on both sides.